A mapping company estimates one afternoon to get its tile-generation agent running commands on company hardware: download the ready-made executor, start it, done. The company reaches Claude through Claude Models on Google Cloud (Anthropic managed).

That estimate is missing a development task. In Claude Managed Agents (beta), running tools on your own infrastructure is a self-hosted sandbox, and the executor is called a worker. On Claude Models on Google Cloud (Anthropic managed), you write your own worker instead of running a prebuilt one.

The worker's job is to carry out the agent's bash and file tool calls on the company's machines and send each result back. On this platform it authenticates with the platform's credentials instead of an environment key. If tools don't have to run on company infrastructure, a cloud environment leaves nothing to host.